**Does anyone have to write a script to renew tokens?**

An infrastructure lead maintains a small script that swaps expiring tokens for her Claude Code users. She assumes that she must build something similar before sales staff get Claude for Outlook and Excel on a third-party platform.

Claude Code supports helper scripts for token rotation. The Claude Office add-ins refresh tokens automatically, and the mechanism follows the connection path:

- **LLM gateway:** a bootstrap endpoint, which the add-in calls to obtain its gateway configuration.
- **Amazon Bedrock, keyless Microsoft Foundry, and Entra gateways managed from the Enterprise Admin Console:** Microsoft Entra ID.
- **Google Cloud Vertex AI:** Google OAuth.

One case is not automatic. A gateway token typed by hand into the add-in UI never refreshes itself, and the user must sign out and back in when it rotates. Her company uses a gateway, so a bootstrap endpoint is what she should set up.